Rafael, a data engineer, wonders whether Claude Code could drive its tools from a program that it writes. His organization's administrator, Hana, has the opposite question: whether she can keep such an experiment switched off for everyone.

Both are asking about Code Mode, which Claude Code 2.1.323 (November 12, 2026) added. In Code Mode, Claude writes JavaScript to call its tools. The release described it as experimental and opt-in, so updating Claude Code doesn't enable it; someone has to turn it on. It can also be turned off for an organization.

Rafael confirms with `claude --version` that he has 2.1.323 or later. The steps for turning Code Mode on, and the steps Hana needs for turning it off for the organization, are at https://code.claude.com/docs/en/code-mode.